**Tracking a Zoom meeting's lifecycle through events**

Scheduling a Zoom meeting produces `meeting.created`, changing its settings produces `meeting.updated`, and removing it produces `meeting.deleted`. The beginning and end of the meeting are signaled by `meeting.started` and `meeting.ended`. Arrivals and departures come through as `meeting.participant_joined` and `meeting.participant_left`, and on an arrival the person's name is available at this path:

```javascript
event.payload.object.participant.user_name
```

All seven are among the common events named by `setup-zoom-websockets`, the WebSockets skill in the Zoom plugin for Claude.